**Organization settings > Connectors** in claude.ai is where a Claude Enterprise Owner enables **Tunnel OAuth configuration**, the setting that holds OAuth URLs for a tunneled MCP server.

1. Remove the server's existing connector, if any. Each member then has to connect again.
2. Click **Add** or **Add connector**, and select the custom connector option (type **Web** if asked).
3. Enter the URL, name and authentication settings.
4. Open **Advanced** if it appears. With OAuth as the **Sign-in method**, turn on the setting under **OAuth client**.
5. Enter the values, which can't be changed later, plus any client ID, and click **Add**.